How can an accounts payable lead see whether an invoice agent performs on real work before her clerks hand anything over to it? Phase 3 of the playbook from Anthropic's forward deployed engineering (FDE) team covers this stretch. The phase is called Build, evaluate, and prove it in production, and it appears in the December 7, 2026 article "How Anthropic's engineers turn ideas into AI agents." The working team builds an agent prototype, creates the evals (the tests that measure the agent), and hillclimbs the agent against them, meaning it keeps improving the agent's results on those evals. The team also sets up production and runs the agent in production shadow mode, alongside the team that does the work today. In her case the clerks keep processing invoices while the agent runs beside them.